**Incomplete JSON arrives without an error**

A Claude API request can return with no error and still contain half a JSON object, even when Claude Opus 5 was given a JSON schema through structured outputs. A repair ticket might end like this:

```plaintext
{
  "unit": "4B",
  "trade": "plumbing",
  "urgent": true,
  "summary": "The pipe under the
```

Since the API raises nothing for a reply that gets cut off, an app has to look for the problem itself on each response. The field that reveals why Claude stopped is `stop_reason`.